**The `PATH` requirement for language server binaries**

The language server binary behind a Claude Code code intelligence plugin must be on the `PATH` of the shell you start `claude` from. Each plugin's README gives the command that installs its binary. After installing, check that the shell finds it. For TypeScript:

```
which typescript-language-server
```

In PowerShell, use:

```
Get-Command typescript-language-server
```